**We're about to ship our Zoom Contact Center web integration. My understanding is that we should double-check the SDK and API names before release rather than trust what we wrote down earlier. Right?**

That's right. The Contact Center Web preflight runbook, a checklist in the partner-built Zoom plugin in Anthropic's knowledge-work-plugins repository, warns that Zoom SDK and API names can drift by version. It says to validate the current names against the docs or raw docs before release. The official docs it lists are https://developers.zoom.us/docs/contact-center/web/ and https://developers.zoom.us/docs/contact-center/web/sdk-reference/, and the raw docs path it gives in the repo is `raw-docs/developers.zoom.us/docs/contact-center/web/`.